Starting the shell, enforcing a timeout and checking commands for safety are all jobs for your own code when Claude works with a command line through the Claude API bash tool (`bash_20250124`). It is a client tool, meaning Claude never executes anything itself. Choosing the command is the only piece Claude handles, so an implementation has to supply the process, the deadline and the validation.